**Q: When would I have two agents loop on an output, and when would I have one lead agent hand out tasks?**

These are two of the coordination patterns in Anthropic's article "Building multi-agent systems: When and how to use them." The loop is called generator-verifier: a generator and a verifier keep looping until the output is accepted. Anthropic suggests it for quality-critical output with explicit evaluation criteria. The lead-agent arrangement is called orchestrator-subagent: a lead agent plans and delegates, and each subagent ends after one bounded task. That pattern suits a task that breaks down clearly.